Before opening intake documents, a nurse manager with a MacBook wants some visible sign that the Claude app on her laptop follows the hospital's HIPAA setup. A coworker on another computer says he sees a marker at the top of the window, but she sees nothing.

Claude Desktop shows a **HIPAA configured** label in the title bar. Two steps bring it into view for her: restart the app, then open the sidebar, because on a Mac the label is visible with the sidebar open.

The label confirms local coverage only. It doesn't show that the hospital's Enterprise organization has applied the unified HIPAA configuration, which extends coverage to several cloud features. That confirmation appears in Organization settings > Data and privacy, and protected health information stays out of newly covered features until all applicable checks pass.